**MCP Streamable HTTP transport**

Streamable HTTP is the Model Context Protocol (MCP) transport that enables a client to communicate with a remote MCP server. Messages from client to server travel as HTTP POST requests, and Server-Sent Events can optionally be used for streaming. The transport supports standard HTTP authentication methods, including bearer tokens, API keys and custom headers. For obtaining authentication tokens, MCP recommends OAuth.